**Q: Getting a 403 when retrieving a Claude Tag Bundle. Which error codes could be behind it?**

The Claude API's beta Get Bundle endpoint, `GET /v1/organizations/claude_tag/bundles/{bundle_id}`, has four specific error codes, and each comes with HTTP status 403:

- `api_key_scope_missing`
- `claude_tag_writes_not_enabled`
- `compliance_configuration_restricted`
- `organization_level_scoped_api_key_required`

To find out which one you hit, look at the value of `error.details.error_code` in the response body. These four aren't the only possible failures, since the endpoint can also return the Claude API's general HTTP errors. A Bundle, the object being fetched, is a named set of access that Claude can use in a Slack channel or workspace.